**Default skill loading in Claude Code**

Model-invocable skills, the ones that Claude can load on its own in Claude Code, load in two stages by default. Their names and descriptions load at session start, and Claude sees them in every request. The full content enters the conversation only when you invoke the skill with `/<name>` or when Claude loads it automatically. As a result, such a skill has a low context cost until it is used.